`system` and `tools` lose their keep-as-last-sent status in a running Claude API conversation when they hold a secret, injected text or personal data that must be deleted. The harness has to stop sending that content everywhere, in running conversations as well as new ones. It removes the content from `system` and `tools`, then deletes all the thinking blocks of those running conversations. Each block can repeat the text and cannot be read or edited, so the preserved thinking is given up.